**Task titles showing up in the taskbar**

During a screen share, a product manager right-clicks the Claude icon on his Windows taskbar, and the titles of his recent tasks appear for everyone on the call. He asks Wen, the IT administrator, to make that list go away.

Claude Desktop on third-party (3P) adds entries of its own to the operating system, such as the Windows taskbar jump list, the macOS Dock menu and Spotlight, and folder menus. The entries can include the titles of Code sessions and tasks, and the paths of folders. Setting `disableDeepLinkRegistration` to `true` removes them.

The setting has a cost. It also stops `claude://` links from opening the app, and signing in to a plugin server outside **Code** needs those links. Wen checks whether the team signs in to plugin servers that way before changing the setting.